Tables 3 and 4 in Task 5 (Report Assembly) of the initiating-coverage skill, from the equity-research plugin in Anthropic's anthropics/financial-services repository, are revenue breakdowns read from the financial model's `Revenue Model` tab. Table 3, Revenue by Product, has 20-30 rows and typically starts around row 5 of the tab. Table 4, Revenue by Geography, has 15-20 rows and typically starts around row 40. Each table shows the product name or region, historical years, projected years, % of Total and YoY (year-over-year) Growth.